**How does Claude Platform on AWS know which workspace my call belongs to, and what stops someone from naming a different one?**

Each request states its workspace in the `anthropic-workspace-id` header, using an ID such as `wrkspc_01JwQvzr7rXLA5AGx3HKfFUJ`. Whether the caller gets in is up to AWS identity and access management (IAM): you write policies that name the workspace's Amazon Resource Name (ARN), and those policies grant or deny access to that workspace. A policy that denies a workspace is what blocks a caller who names it.

The Claude Console behaves differently. A Console session on Claude Platform on AWS covers the whole organization, and some Console pages bypass IAM checks, so the ARN policies don't give the same coverage there.